**Attaching an S3 path when a session starts, in Python**

You have a file at `s3://my-bucket/data.csv` and want one self-hosted Claude Managed Agents session to work on it. Anthropic won't mount it, but you can attach its location to the session at creation so that your sandbox launch code can fetch it before tools run. With the Python SDK and the Managed Agents beta, the location goes in the `metadata` argument of `client.beta.sessions.create`, next to the agent and environment IDs:

```python
session = client.beta.sessions.create(
    agent=agent.id,
    environment_id=environment.id,
    metadata={"input_file": "s3://my-bucket/data.csv"},
)
```